The `managed-agents-2026-04-01` beta header is a requirement for the agent toolset in Claude Managed Agents, which holds built-in tools such as `read`, `write`, `grep` and `bash`. A beta header opens access to an experimental feature before it joins the standard API. The header value is separate from `agent_toolset_20260401`, the identifier that enables the full toolset when an agent is created.